**I connected my work Microsoft account to Claude, and now I'd like to use my Hotmail one. Can I add it alongside, or flip between them somewhere?**

Claude's Microsoft 365 connector holds one Microsoft account at a time, so the two can't be connected together. On Free, Pro, Max, and Ultra plans, moving between a work or school account and a personal account means disconnecting and then connecting again. Find Microsoft 365 in your connected services, disconnect it, reconnect, choose "Personal account" in Claude on the web, and sign in with your Hotmail address. The same disconnect-and-reconnect approach applies in the other direction. Team and Enterprise plans aren't shown the personal account option.